A school district's desktop technician has laptops running a mix of Claude Desktop releases. Next week, staff are supposed to start signing in with their Google accounts from inside the app, and she needs to know which machines to update first.

The district is connecting Claude Desktop on 3P (the desktop app configured for third-party inference) to Claude Models on Google Cloud (Anthropic managed), the Claude API operated by Anthropic and billed through Google Cloud. The connection needs a Google Cloud project that's set up for the service and Claude Desktop 19.9903.0 or later on each device.

Her chosen method raises the minimum. In-app Google sign-in, in which users click **Sign in with Google Cloud** and sign in through their browser, needs Claude Desktop 19.28495.1 or later. She updates every laptop to at least 19.28495.1 before deploying that method, and she confirms that the project is set up for the service.